**Keeping quoted passages on one line in a citation list**

Passages quoted in Claude API citations can contain line breaks; the Claude Cookbook's PDF example returns one with `\r\n` in the middle of a sentence. Printed as they are, such quotes would break across lines in a reference list. The cookbook's remedy in Python is to swap newline and carriage-return characters for spaces and then squeeze repeated spaces down to one by splitting and rejoining. Both operations apply to the citation's `cited_text` attribute:

```python
for citation in content.citations:
    cited_text = citation.cited_text.replace("\n", " ").replace("\r", " ")
    print(" ".join(cited_text.split()))
```

Here `content` is a text block of the response that carries citations.